The owner of a family bakery has a black and white picture of her grandfather outside the original shop and wants it in color to print for the counter. She is unsure what words to use when asking, and whether she will get something she can actually print or only advice.

The Colorize Photos plugin for Claude includes a skill named colorize-photos, and its description covers both questions. It is meant for use whenever the person asks for a colorized photo, or for requests such as "colorize old photos," "colorize black and white photos" or "photo colorizer." Ordinary phrasing along those lines matches what the skill is described as handling. As for the result, the description says the skill delivers it as a finished file. According to the plugin's listing, the photos it colorizes come from the user's MegaScenes library.